# Goals, Non-Goals, Requirements and Metrics Compared in write-spec

The write-spec skill of the product-management plugin (in Anthropic's repository anthropics/knowledge-work-plugins) is intended for four jobs: shaping a vague idea or user request into a structured document, scoping a feature with goals and non-goals, defining success metrics and acceptance criteria, and splitting a big ask into a phased spec. The middle two jobs depend on four parts of the product requirements document (PRD) it produces, and those parts play different roles.

| Part | What it records | How it is organized |
|---|---|---|
| Goals | Specific, measurable outcomes | 3-5 items, user goals distinguished from business goals |
| Non-Goals | What the feature explicitly will not do in this version | 3-5 items, each with a brief reason |
| Requirements | What is to be built, by priority | Must-Have (P0), Nice-to-Have (P1), Future Considerations (P2), each with acceptance criteria |
| Success Metrics | Measures with specific targets | Leading indicators and lagging indicators |

A goal is tested with the question "How will we know this succeeded?" The skill insists on outcomes over outputs, so "reduce time to first value by 50%" is acceptable while "build onboarding wizard" is not.

A non-goal works in the opposite direction by marking adjacent capabilities as out of scope. The skill suggests reasons such as not enough impact, too much complexity, a separate initiative, or being premature. According to the skill, writing these down prevents scope creep during implementation and sets expectations with stakeholders.

The two kinds of success metric differ in timing. Leading indicators change quickly, whereas lagging indicators change over time, and the PRD gives specific targets for both.